CLAUDE.md gives Claude Code persistent context that loads in every conversation. It suits project conventions and rules of the "always do X" kind. A typical entry reads:

```markdown
Use pnpm, not npm. Run tests before committing.
```

The signal to add a line is repetition: once Claude has gotten a convention or a command wrong twice, that convention or command belongs in CLAUDE.md.